Tool execution, meaning the running of the tools that an agent uses, is assigned differently on the three paths for building with Claude. Messages API developers run their own tools, and their own infrastructure too. The Claude Agent SDK provides tool execution together with the agent loop, in a process that the developer operates. Claude Managed Agents places tool execution with Anthropic, which hosts it alongside the agent loop and the runtime.